**Q: I like leaving Claude Code running unattended, but it makes me a bit nervous. What safety changes arrived in 2.1.205?**

Claude Code 2.1.205 made three such changes, two of them in auto mode, one of its permission modes.

First, auto mode gained a rule that blocks tampering with session transcript files. Second, auto mode now asks before running `rm -rf` on a variable it can't resolve from context.

The third change concerns background task notifications. They now state explicitly that no human input has occurred. The purpose is to prevent fabricated approvals that appear in the transcript from being acted on.